The Video Merger plugin in the Claude marketplace does more than its main task of joining 2 to 10 videos from a MegaScenes library into one MP4. It can list the videos that are in the user's MegaScenes library. It can also show the user's account and their credit balance.